On Monday morning an engineer timed her insurance-claims summarizer from a laptop. On Thursday night she timed a reworked version from a build server, and it looked much faster. In production nobody noticed a difference.

Those two numbers can't be compared, because Claude API latency varies with traffic load and time of day. A fair comparison times the current setup beside the changed one and never relies on an earlier number. It has five conditions:

- Both setups run in the same run.
- They handle the same tasks.
- They are interleaved, alternating between current and changed.
- The client sees what production sees.
- The prompt cache is warm.

She rebuilds her test so that one client, matched to production, warms the cache and then alternates the two versions across one set of claims. The difference from that run is the one worth reading.